**Recognizing the person in the browser**

A session cookie in the browser, or something equivalent, is how a Model Context Protocol (MCP) server commonly learns which user has opened a link it issued. The server needs this knowledge in URL mode elicitation (sending the user to an external URL for sensitive interactions), because an attacker could forward the link to a victim. In MCP version 2026-07-28, the component typically leveraged to identify the user through that cookie is the MCP authorization server.